**If I shut my laptop halfway through a long Cowork job, does it die? I assumed it all ran on my machine.**

A cloud session keeps going. With Claude Cowork in the cloud, Claude's work runs on Anthropic's servers instead of your computer, so it continues in the background after you close the laptop.

Your sessions and files are saved to your Claude account, which means the same ones are available on desktop, web, and mobile. You could start a task at your desk and check on it from your phone later.

There is one limit to plan around. A cloud session reaches folders you've connected on your computer only while the Claude Desktop app is open there, so a running session loses access to local files when the app is closed.